Qualified legal counsel should review a contract analysis from Anthropic's Legal Productivity Plugin before anyone relies on it for legal decisions. The plugin helps with legal workflows and does not give legal advice, and Claude is instructed to pass this warning about counsel's review on to the user every time. The requirement to always give the reminder is written into the notes of the plugin's `/review-contract` skill.